**Q: I'd like Claude to fire off several tool calls at once in the same turn when they're independent of each other. Is there a known trick for nudging it that way?**

One known approach is the batch tool meta-pattern. The Claude Cookbook at platform.claude.com/cookbook covers it in "Encouraging parallel tool calls with a batch tool", an Anthropic-authored recipe from March 2025 in the Tools category. The recipe uses a batch tool to encourage Claude to make parallel tool calls within a single turn. Take the word "encouraging" in the title literally: the pattern is presented as a way to steer Claude toward parallel calls, so plan around it as a nudge.